Leila runs the platform team at a travel startup. A deployment bot has its own explicit membership entry in the default workspace, and she expects that deleting this entry will shut the bot out of that workspace completely.

It will not. With the Claude API's Delete Service Account Workspace Member endpoint (`DELETE /v1/organizations/workspaces/{workspace_id}/service_accounts/{service_account_id}`, authenticated with an `org:admin` OAuth access token), deleting an explicit default-workspace row makes the service account revert to the implicit `workspace_user` membership. The explicit row is gone, but the bot remains in the default workspace as a `workspace_user`.

Sending the delete a second time does not finish the job either. That request would target the implicit membership, where the endpoint returns 200 as a no-op and the membership persists. Leila should record the bot as still holding `workspace_user` there.